**Q: Am I right that the Webex Meetings plugin for Claude is meant to cover more than booking calls? I thought it dealt with transcripts and recaps as well.**

That's correct. The Claude marketplace listing for the Webex Meetings plugin describes its purpose this way: "Streamline meeting management with automated scheduling, transcript access, and recaps." By the listing's own account, then, scheduling is one of three things the plugin offers, alongside access to meeting transcripts and recaps of meetings. The tool names on the same page match that description: `webex-create-meeting` and `webex-update-meeting` relate to scheduling, `webex-list-transcripts` to transcripts, and `webex-get-meeting-summary` to recaps.